`memory/people/{name}.md` is the per-person profile file used by the memory-management skill in Anthropic's productivity plugin (anthropics/knowledge-work-plugins). When a user asks Claude to remember a person, the skill tells Claude to create that file or update the existing one. If the person is important, Claude also adds them to Key People in CLAUDE.md, the short working-memory file. The skill further instructs Claude to capture nicknames, which it describes as "critical for decoding."